Settings > Capabilities in the Claude Console (platform.claude.com/settings/capabilities) holds the organization-wide control for Claude's web search tool, the tool that gives Claude real-time web content. Web search stays enabled unless an administrator disables it there, and the same page lets the administrator restrict the domains that it searches. Once it is disabled, any Messages API request that lists the tool fails with a 400 `invalid_request_error` stating that web search is not enabled. The failure rejects the request and does not appear as an error code inside a search result.